Claude told a translator her local time and recalled a past chat, yet the bureau's tool-approval service recorded nothing before either action. Its developer had **Validate tool calls** on and expected an event for each.

Under Inference hooks for Claude Enterprise, `tool_call` events ask the AI security server for a verdict before tools run, but they might leave out some of claude.ai's own tools. Examples are tools that:

- list, search for or suggest connectors, plugins or skills
- suggest starting research or turning on web search
- search for other tools
- switch to a larger model
- end the chat
- give Claude the user's local time
- read the user's own past chats and saved memory

These calls and their results stay in the conversation, so the next `prompt` event from it, if there is one, includes them.